**Folder access in Claude Desktop**

Claude Desktop lets you give Claude access to a folder on your computer, after which Claude can read, organize, and create files in it. Claude reaches local files only while Claude Desktop is open. By default, it asks before permanently deleting files in folders you've connected. Folder access is part of unified Claude, where chat and Claude Cowork share a conversation, on Pro, Max, and Ultra plans and on Team and Enterprise plans with **Chat and Cowork unified** turned on.